**Q: Enrichr MCP Server shows a "Verified" label in the Claude marketplace. Am I right that this refers to the developer's identity?**

Yes. "Verified" is the developer tier shown on the Claude marketplace listing for Enrichr MCP Server, a Model Context Protocol (MCP) server for gene set enrichment analysis through the Enrichr API. The marketplace explains the tier in one sentence: "Verified plugins come from developers whose identity Anthropic has verified." The listing credits Tianqi Tang as the maker, so the label tells you that Anthropic has verified the identity of the developer behind this plugin.